A mobile developer comments `@claude add a loading spinner to the login screen` on an issue, waits ten minutes, and gets nothing back. When the Claude Code GitHub Action stays silent after a mention, these checks on the repository cover the setup and access causes:

1. Verify that the Claude GitHub App is installed on this repository.
2. Check that workflows are enabled for the repository.
3. Make sure the API key or OAuth token is set in the repository secrets.
4. Confirm that the person who commented has write access to the repository. Some exceptions apply to who can trigger runs.

If she was recently added to the project with read-only access, the fourth check is the one to look at first. The comment text matters as well: it has to contain `@claude` as a complete word.